**Q: Which asset classes does the client-review skill's allocation table break out?**

There are seven: US Large Cap, US Mid/Small, International Developed, Emerging Markets, Fixed Income, Alternatives and Cash. They form the rows of the table in the Allocation Review step, the third step of the client-review skill in the meeting-prep-agent plugin of Anthropic's anthropics/financial-services repository. The step compares the client's current allocation with the target allocation. For each asset class the table has columns for Target, Current, Drift and Action, so a reader sees how far the holding has moved from its target and what is proposed in response.